The beta header `fallback-credit-2026-07-01` belongs to fallback credit, a Claude Platform feature in beta. With it, a request that Claude refuses can come back with a token in `stop_details.fallback_credit_token`, and a second attempt on a fallback model redeems that token. Not every refusal carries one. The beta is offered on the Claude API, Claude Platform on AWS, Microsoft Foundry, Amazon Bedrock (bedrock-runtime too), and Claude Models on Google Cloud in both its Anthropic managed and Google managed forms.